# How to measure a subagent-as-tool change with the single-agent-loop-kit

Step 4 of the skill in Anthropic's single-agent-loop-kit repository replaces a handoff to a subagent with a tool call. Measurement begins before the edit.

**1. Confirm that the eval can see the change.** List the subagent's chains, meaning sequences where one agent runs and another uses what it found:

```bash
python3 <skill folder>/scripts/chain_coverage.py <traces file> .claude/hillclimb/<flow> baseline --exclude <router> --agent <name>
```

Each listed chain needs a baseline task that runs it whole and grades its end. Read the "Break map" in `PLAN.md` for the breaks this kind of change can cause. When a touched chain or break has no task, stop and say so. The chain's task must exist before the change; a break map gap is the person's call.

**2. Run and compare.** After the change, run the eval as the next variant, write `change.md` in the variant directory with what changed on its first line, and compare:

```bash
python3 <skill folder>/scripts/compare.py .claude/hillclimb/<flow> <last kept variant> <this variant>
```

**3. Open the traces.** Read every task that calls the tool, passing ones included. Check that the call carried each fact the subagent needed and that the conclusion and its caveats reached the customer's reply unchanged. Count caveats in both the result and the reply, because a wording check can pass while one of these two new handoffs drops something.

**4. Read the neighbours.** Chained tasks show whether the structured result helps or loses detail that the old free-text summary carried. In tasks that never used the subagent, the main agent should not begin calling the tool where it did not delegate before; "Paths that changed" in the comparison shows any new route. Check the main agent's input tokens per call as well, since the longer prompt and extra tool definition are paid on every call of every task.